# Code review: updating a Claude Desktop managed configuration for v1.14271.0

This review covers a managed configuration, the set of keys an administrator provisions, for a third-party (3P) deployment of Claude Desktop. It was written for v1.13576.0 (2026-06-16) and is moving to v1.14271.0 (2026-06-18). The relevant key-value pairs are:

```json
{
  "betaFeaturesEnabled": true,
  "chatCodeExecutionEnabled": true
}
```

**Blocking: old key name.** v1.14271.0 renamed `chatCodeExecutionEnabled` to `chatAdvancedFileAnalysisEnabled` in a breaking change. The feature lets Claude analyze attached spreadsheets, presentations and similar files by running code in a sandbox scoped to the session's attachments. It remained off by default, so set it under the new name.

**Should fix: deprecated switch.** `betaFeaturesEnabled` arrived in v1.13576.0, where false disabled all beta features, including the Chat tab. v1.14271.0 deprecated it in favor of `chatTabEnabled` and `chatAdvancedFileAnalysisEnabled`, and it made the Setup window's Beta label informational only. The suggested replacement is:

```json
{
  "chatTabEnabled": true,
  "chatAdvancedFileAnalysisEnabled": true
}
```

**Suggestion: sign-in reminder.** Consider adding `inferenceSessionLifetimeSec`, which was new in v1.14271.0. When it is set to your identity provider's session lifetime, users see a re-authenticate reminder before their sign-in expires.

**Suggestion: per-user folders.** If the configuration also sets `allowedWorkspaceFolders`, revisit any path that hard-codes one user's location. v1.14271.0 added expansion of `~` and of environment variables such as `%APPDATA%` and `%OneDriveCommercial%`, so one entry can resolve to a different path for each user. That release also added a per-folder pre-select option, which shows an administrator-configured folder as a ready chip when a user starts a new task, and it removed the "Create workspace folder?" prompt for such folders.